Before an application uses an API capability on Claude Platform on AWS, it needs permission for that capability. Permission comes from an IAM policy built from two kinds of values: action names and resource ARNs, which identify the resources concerned. Since requirements are specific to each capability, writing the policy begins with looking up the IAM actions that the capability requires.